**Q: I heard research preview MCP tunnels keep working, so I assumed ours needs zero attention until we replace it. True?**

It keeps working, but one thing has a clock on it. The server certificate of a Claude Enterprise tunnel marked "This is a beta tunnel" expires after 90 days. Until the replacement tunnel takes over, check that certificate renewal actually runs for the old install, whether that install is on Helm or on Docker Compose.

On Docker Compose, leave the old install's renewal job on the host's schedule until you reach the step where you stop that install. Keep the old install's chart unchanged during this period too, because this kind of tunnel can't be upgraded in place and has to be replaced.